No separate endpoint is involved when a Claude model is asked for faster output; the request goes to the usual Messages API endpoint and receives faster inference. That fact settles a data handling question. Whether a request runs at `"fast"` or `"standard"` speed, zero data retention (ZDR) applies, subject to the restrictions that exist for Covered Models. Claude Platform accordingly lists fast mode, the premium option switched on with `speed: "fast"`, as eligible for ZDR.